To choose which model searches your code for vulnerabilities, run `/model` in your Claude Code session first and begin the scan afterward. That works because the Claude Security plugin runs its hunting, verifying, patch-writing and patch-reviewing agents on the session's model, with only a few supporting steps going to the `sonnet` alias instead. There is no extra API key or provider setting to configure for a session scan, since the plugin doesn't call models itself.